**Cowork under Anthropic's BAA**

Cowork in Claude Desktop is eligible under Anthropic's Business Associate Agreement (BAA) with the HIPAA configuration applied. That configuration is applied by the Claude Enterprise organization's Primary Owner to Claude Code (local mode) and Cowork (local mode), separately from enabling HIPAA. Cowork in the cloud is not covered under the BAA. In an organization that has enabled HIPAA but not applied the HIPAA configuration, Cowork is not covered, although members can still use it where an Owner has it turned on.